A warehouse label-printing tool has its environment ID hard-coded from the days of a laptop trial. Now the team has deployed its agent server with Helm, and the developer looks for the `compose-sandbox` name he remembers.

That name belongs to the quickstart stack of self-hosted Claude Managed Agents. The Helm charts create an environment called `default` instead. A session needs the environment's ID along with an agent ID, and the `ant` CLI prints every environment's name and ID:

```bash
ant beta:environments list
```

He runs it in the terminal pointed at the new server, finds `default`, and exports its ID in place of this example value:

```bash
export ENVIRONMENT_ID=env_01595EKxaaTTGwwY3kyXdtbs
```

If the team later runs workers of its own, the ID to use is the one that the admin CLI printed when those workers were set up.